The `resolution_ids[]` query parameter of the Claude API's List Connector Request Requesters endpoint narrows the results to requests that specific decisions answered. It takes up to 100 `resolution_id` values, each prefixed `rsln_`. All entries answered by one decision share that decision's `resolution_id`, so passing a single value lists the members whom that decision answered. The endpoint belongs to the Connectors API, which is in beta and restricted to Claude Enterprise organizations without HIPAA readiness enabled.